Whimsical is a plugin listed in the Claude marketplace on claude.com. It lets users create and edit flowcharts, mind maps, wireframes, and other diagrams and docs from Claude. The listing sits at claude.com/marketplace/plugins/whimsical, carries an "Add to Claude" button, and sums up the plugin in one line: "Create and edit flowcharts, mind maps, wireframes, and other diagrams and docs".